`stop_reason: "max_tokens"` in a Claude Messages API response means that the output reached the `max_tokens` limit set in the request and was cut off there. The two remedies are raising `max_tokens` or continuing the response with another request. Requests that enable Resumable Messages (beta) use that feature's own handling instead. A Python SDK example with `claude-opus-5-6` and a very small limit:

```python
client = anthropic.Anthropic()
response = client.messages.create(
    model="claude-opus-5-6",
    max_tokens=10,
    messages=[{"role": "user", "content": "Explain quantum physics"}],
)

if response.stop_reason == "max_tokens":
    print("Response was cut off at token limit")
```